**Briefing: Rogo and Its Use of Claude**

**The company.** Rogo is an AI platform built specifically for finance. Anthropic's customer Q&A with Rogo lists it as a startup in the software industry, located in North America, and names the Claude Platform as the Anthropic product it uses. Strib Walker, Head of Product at Rogo, answered the questions. He described the company's work in plain terms as helping institutions operationalize AI inside their firms.

**Scale.** According to the Q&A, more than 35,000 financial professionals use Rogo. They work at major banks, investment firms, and advisory practices, and together they run over 50,000 queries a day across research, analysis, and artifact generation. Artifacts here are finished work products, such as PowerPoint decks and Excel files.

**The Claude models.** Walker named two models as integrated across the Rogo platform: Claude Opus 4.7 and Claude Sonnet 4.6. He said they powered parts of the core research, analysis, and artifact-generation experience that Rogo's customers rely on every day.

**How the models are available.** Anthropic models are available through Felix, Rogo's agent orchestrator for end-to-end financial workflows. Felix handles the multi-step assignments that Walker said define work in finance: building decks, financial models, and documents from start to finish, with the structure, formatting, and rigor that the work demands. Claude is not the only model behind it. Walker described Claude as "one of several frontier models Rogo draws on inside Felix."